**Why can't I find `setMaxTokens()` on `MessageCreateParams` in the Anthropic Java SDK?**

It doesn't exist. Request and response objects in the Anthropic Java SDK are immutable, meaning their values are fixed once the object is created, so they expose no setters. You supply values through a builder before the object exists.

Most of these classes come with two things: a builder for creating an instance, and a `toBuilder()` method that turns an existing instance back into a builder. When you want a different `maxTokens`, call `toBuilder()` on the params you have, set the new value on that builder, and call `build()` to get a modified copy. The word "most" matters, because union classes and enum-like classes such as `Model` have neither a builder nor `toBuilder()`.